**`IsError` on `mcp.CallToolResult` (MCP Go SDK)**

`IsError` is a field of `mcp.CallToolResult` in the Model Context Protocol (MCP) Go SDK. The Go weather server from the MCP tutorial sets it to `true` to mark a tool call as failed, for example when a request to the National Weather Service API does not succeed. The result also carries an `mcp.TextContent` message explaining the problem. The handler's own Go `error` return value stays `nil` in these cases.

```go
if err != nil {
	return &mcp.CallToolResult{
		Content: []mcp.Content{
			&mcp.TextContent{Text: "Unable to fetch forecast data for this location."},
		},
		IsError: true,
	}, nil, nil
}
```